Seating 150 wedding guests without putting feuding relatives together is the job of an event-planning app that runs on Claude Haiku 4.5. Its developer has been adding "work through it slowly first" to the prompt and wants a proper switch instead. He has read that newer Claude models choose their own amount of reasoning.

That behavior is adaptive thinking, in which the model decides how much to think and effort steers it. Claude Haiku 4.5 does not use it. This model supports manual extended thinking, where the developer turns thinking on and sets the allowance himself.

In practice, the request sets `thinking.type: "enabled"` and supplies `budget_tokens`, the manual thinking budget. If he later prefers the model to decide, Claude Haiku 5.5, the current Haiku model, uses adaptive thinking.